Before leaving Claude Code while a long MCP (Model Context Protocol) job is in progress, check what type of server is running it. For one type, exiting also ends the server's process: the stdio server. With an MCP task on that kind of server, either wait for it to complete or use `/tasks` to stop it, and only then exit. You can skip this precaution only when the server's own documentation states that tasks carry on once the server has stopped.